Prompt injection is an attack in which malicious actors hide instructions in content such as a web page, an email, a document or a form field, in order to trick an AI agent into acting against the user's wishes. The user may never see the instructions. In its August 2026 Claude in Chrome announcement, Anthropic gave an example: if Claude has been asked to draft email replies, a hidden instruction in one message could tell it to forward the user's other emails to the attacker.